Content can be pulled under DMCA §512 with no judicial review, on the strength of a takedown sworn under penalty of perjury. It can be put back through a counter-notice, which is also sworn and which consents to federal jurisdiction. Either decision can turn into litigation. That is how Anthropic's ip-legal plugin explains why it calls the notice-and-takedown system fast, cheap and consequential, in the purpose statement of its `/ip-legal:takedown` skill in the anthropics/claude-for-legal repository.